An AI-native SDLC (software development lifecycle), as diagrammed in Anthropic's article "The path to an AI-native SDLC," divides work between Claude and a person. Claude drafts the intent, which states what to build, writes the spec, plans then writes code, runs tests and fixes failures, reviews every pull request (PR), and diagnoses incidents. A person accepts the intent, signs off the spec, approves the plan, checks the results, approves the PR and release, and decides what to fix. Production issues feed back into planning.